**The cache write premium in Claude API prompt caching**

The write premium in Claude API prompt caching makes the first call cost more than an uncached one, because that call stores the prefix. Later calls read the prefix back cheaply. A Claude Cookbook demo (August 9, 2026) on Opus with a prefix of about 13K tokens showed the pattern. With auto caching, set by `cache_control={"type": "ephemeral"}` on the request, two calls cost $0.0822 and $0.0088, totaling $0.0910. Uncached, they cost $0.0659 and $0.0688, totaling $0.1347. Caching was 32% cheaper across the pair.